**Summarizing a Ruby tool run once it passes 100,000 input tokens**

To summarize a growing tool conversation when it gets large, compare `message.usage.input_tokens` against a limit on every message that the Anthropic Ruby SDK's beta tool runner yields. When the count exceeds the limit, call `#compact_before_next_turn`, available with the `compact-2026-09-04` beta. No guard against a repeat is needed: the response holding the summary is yielded to the same block, and a call made while handling it has no effect.

```ruby
runner = client.beta.messages.tool_runner(
  model: "claude-sonnet-5-6",
  max_tokens: 1024,
  betas: ["compact-2026-09-04"],
  messages: [{role: "user", content: "Find every page that mentions rate limits."}],
  tools: [search_docs]
)

runner.each_message { |message| runner.compact_before_next_turn if message.usage.input_tokens > 100_000 }
```